**Q: My team lead wants one number to decide which Claude model is "fastest" for our pipeline. Tokens per second?**

Give them seconds per completed task, measured on your eval. Tokens per second describes how quickly a model writes, and a faster model isn't automatically a faster task: one candidate may write several times as many tokens or take more calls, while a more capable one sometimes finishes in fewer turns. Seconds per completed task absorbs all of those effects.

Report output tokens per task beside that number for each Claude model. The model writes output tokens one at a time, so the token count helps explain the timing. It shows, for example, when a model with high output speed lost its lead by writing far more.